# `"transport": "policy-only"` and `orgPluginSettings`

A `managedMcpServers` entry with the following transport sets tool permissions for a plugin's MCP server in Claude Desktop on 3P without connecting to anything:

```json
"transport": "policy-only"
```

The entry also carries the server's `name` and a `toolPolicy`. Once it exists, Claude Desktop ignores `orgPluginSettings` for that server. The alternative is to add the server by name to `orgPluginSettings`. Either key needs the name exactly as the plugin's `.mcp.json` declares it.